`/code-review`, the command of the code-review plugin in anthropics/claude-plugins-official, tells Claude to follow one link format precisely when an inline pull request comment links to code. The link is a GitHub URL made of the owner, the repository, `blob`, the full git sha (the commit hash), the file path and a line range:

```
https://github.com/<owner>/<repo>/blob/<full git sha>/<file path>#L[start]-L[end]
```

The command gives its reason for the strictness: with any other format, the Markdown preview won't render correctly.